Remote sign-out from the **Sessions** tab in the Claude for Government web portal does not send a live message to the other browser or application. That browser or application is refused the next time it tries to use the revoked session, and it then asks for a new sign-in. A request already in flight at the instant of revocation may finish, but nothing new can start.